A startup building a tutoring service for corporate training plans to offer eligible clients an option where requests to Claude aren't retained. Its admin hasn't yet accepted the agreement, so the engineers have paused all work on identifying clients in their requests.

They can resume. On Claude Platform, requests for end customers are identified with user profile IDs, and both creating user profiles and sending their IDs are allowed without the Platform Zero Data Retention terms. The engineers can create the profiles and add the IDs to requests now.

The terms are needed for offering zero data retention (ZDR) in promptable offerings, where people can direct or prompt the model. For that, the company must accept them and check which end customers are eligible. A user profile doesn't make a client eligible, so that check remains after the profiles exist.